Customers, vendors and accounts are the three kinds of item that can be fuzzy-matched, meaning matched approximately, from a Claude conversation about a user's books. The Claude marketplace listing that names this capability also shows `list_companies` and the entity tools `save_entity` and `search_entities` among its tools. That listing belongs to the DualEntry plugin for Claude.